**Q: We stream from the Messages API, and on a newer model our strict tool's input landed in one big piece. Is fine-grained tool streaming broken?**

That behavior is expected. Fine-grained tool streaming sends a tool's input to your client as Claude writes it, without the server first buffering and checking the JSON. On models later than Claude 5.5, however, the input of a strict tool (one whose inputs must follow its JSON Schema) can arrive in larger parts or all at once.

The feature belongs to message streaming, which delivers a Messages API response incrementally as server-sent events. Your client should also handle one particular ending: when streaming classifiers stop a response for a possible policy violation, the stream ends with `stop_reason` `"refusal"`.